Claude for Financial Advisors, a plugin from Anthropic, includes an estate-and-tax-brief skill whose first-pass deliverable is a markdown file. After writing that file, Claude is instructed to ask the advisor whether they would like the brief converted to .docx or .pdf. It is told to create neither format unless the advisor asks. The reason the skill gives is speed: those heavy formats are materially slower to produce, so they are made only on request.